**New to this, sorry if it's obvious: why would a Claude Managed Agents agent need system-prompt text about workflows when there's already a `workflows` setting?**

The two do different jobs. In Claude Managed Agents (beta), the `workflows` setting gives the agent the ability to start dynamic workflow runs, which suit work with many pieces. The system-prompt line tells the agent when to use that ability. Don't turn workflows on without such a line.

The line should also carry a condition, never a blanket order to start a run every time. For example: "Start a workflow run when the task covers hundreds of documents; otherwise do the work yourself." Every agent in a run uses tokens, so the condition matters. Note that `multiagent_20261001` enables workflows by default, so agents of that type need the line unless you disable workflows.